**Claude Sonnet 5 and `system.message` events**

Claude Sonnet 5 does not support `system.message`, the Claude Managed Agents (beta) event that appends system-level context for the current turn and later ones. Support exists on Claude Sonnet 5.5 and later, Claude Opus 4.8 and later, and Claude Haiku 5.5. It also exists on Claude Fable 5, Claude Fable 5.1, Claude Fable 5.2, Claude Mythos 5, Claude Mythos 5.1 and Claude Mythos 5.2. The check is made against the agent's primary model only.